Multiplying the ending net operating loss (NOL) balance by the tax rate gives the deferred tax asset, or DTA, that a model records for an NOL carryforward. Subtracting the prior DTA from the current one gives ΔDTA. On the cash flow statement, a decrease counts as a non-cash expense and an increase counts as a non-cash benefit. This treatment closes the NOL schedule formulas in `formulas.md`, the reference for the 3-statement-model skill in the model-builder agent plugin of Anthropic's anthropics/financial-services repository.